`cache_creation_input_tokens` and `cache_read_input_tokens` appear in the usage field of a Claude response when prompt caching is in use. As the Claude Academy course "Claude with Google Cloud's Vertex AI" explains, the first request with cacheable content reports `cache_creation_input_tokens`, which shows how many tokens Claude wrote to the cache. Subsequent requests with identical content report `cache_read_input_tokens` instead.